The **Scheduled tasks** page is where you manage scheduled tasks in Claude Cowork, and it opens when you click "Scheduled" in the left sidebar. It lists all the scheduled tasks you have created and shows upcoming and past runs, which you can review on any surface. From the page you can pause a task, resume a paused one, delete one, or run one on demand. Clicking into a task lets you manually edit its instructions, cadence, or approval mode (on the web and in Claude Desktop, if your account has modes to choose from).